**Troubleshooting: Claude miscounts objects in a photo**

**Symptom.** An image goes to Claude with a short question such as "How many marbles are in this image?", and the number that comes back is wrong. The Claude Academy course "Claude with Amazon Bedrock" shows such a case: for a photo of 12 marbles, Claude replied "I count 13 marbles in this image."

**What to check.** Look at the prompt first. Simple prompts are a trap in vision work, and the prompt engineering techniques used for text apply equally to images. Guidelines, analysis steps and one-shot or multi-shot examples can dramatically raise accuracy.

**Fix 1: spell out a method and a check.** Have Claude number each unique object as it finds it, then confirm the total by counting a different way:

```
Analyze this image of marbles and determine the exact count using this methodology:
1. Begin by identifying each unique marble one at a time. Assign each a number as you identify it.
2. Verify your result by counting with a different method. Start from the bottom-left corner and work row by row, from left to right.
What is the exact, verified number of marbles in this image?
```

Given this prompt, Claude answered "I count 12 marbles in this image" in the course example, which was correct.

**Fix 2: show a solved example.** One-shot prompting places an example image and its correct analysis ahead of the image to be analyzed. In the course example, a photo labeled as 11 marbles came first, the target photo followed, and Claude correctly counted 12.